`Version: anthropic.Int(agent.Version)` pins a Claude Managed Agents session to a specific agent version in the Go SDK's beta API. It sits next to `ID: agent.ID` in `anthropic.BetaManagedAgentsAgentParams`, and a pointer to that struct is passed as the `OfBetaManagedAgentsAgent` variant of `anthropic.BetaSessionNewParamsAgentUnion`. The variant's spelling depends on the SDK release: Go SDK 2.16.0 and earlier call it `OfBetaManagedAgentsAgents`, with a trailing s.

```go
Agent: anthropic.BetaSessionNewParamsAgentUnion{
    OfBetaManagedAgentsAgent: &anthropic.BetaManagedAgentsAgentParams{
        ID:      agent.ID,
        Version: anthropic.Int(agent.Version),
    },
},
```